**If someone clears context mid-task, does the transcript continue under the same ID?**

*Also, can I validate the IDs with a regex? They all look like `clls_01HxKpLmNoPqRsTuVwXyZaBc`.*

No to both. The Compliance API, whose session endpoints serve Claude Enterprise organizations, creates one local session record per client session ID. A local session is a conversation in a product running on the user's machine, such as Cowork in Claude Desktop. Clearing the context begins a fresh record, and so does opening a new conversation in the client, so a single task can be spread over several records.

As for the regex, store and compare `id` as an opaque string. The format might change without notice, and a pattern check built on today's shape could then reject valid sessions.